When a session host wants the local user to unmute, an app on the Zoom Video SDK for Web receives the request as an event along with a reason for it. Three reasons are defined, namely `'Unmute'`, `'Spotlight'` and `'Allow to talk'`, and the chosen one is found in the payload's `reason` field. The request arrives through `host-ask-unmute-audio`.

```typescript
client.on('host-ask-unmute-audio', (payload: {
  reason: 'Unmute' | 'Spotlight' | 'Allow to talk';
}) => {});
```